On race days, a sailing club's assistant built on the Claude API with Claude Mythos 5.2 reads live wind data through a tool from an outside vendor. When the vendor's feed shuts down mid-chat, the code filters that tool out of the request, and Claude's earlier reasoning about sail choice is lost.

Claude Mythos 5.2 has preserved thinking: each `thinking` block's `signature` records the system prompt, the `tools` and the messages before it, and the API requires a match when the block comes back. Deleting a definition breaks that match.

Leave the wind tool in the `tools` array exactly as sent. Announce the withdrawal with a `tool_removal` block in an appended `role: "system"` message, using the beta `mid-conversation-tool-changes-2026-07-01`, and place it after a user message. If Claude still calls the tool, answer with an ordinary "not available" error.